No reply hit its `max_tokens` limit (700 for the short formats, 3,000 for the long one), yet costs spread widely across three versions of the same 20-issue triage job. The six-section memo cost 2.8 times the one-line reply and wrote six times the output tokens of the two-line reply. Going from two lines to one removed 39% of output tokens and 13% of cost per run. The three versions used different final-answer instructions in Anthropic's August 2026 test, which averaged three runs per format on Claude Sonnet 5 with prompt caching on.